**Google Slides lives in a browser tab, so I searched the remote sessions of Claude's Compliance API for our add-in usage and found nothing. Where is it?**

Look under the local session endpoints, `/v1/compliance/apps/sessions/local`. Office add-in sessions are classed as local even when they run in the Google apps or the Microsoft 365 web apps. The `product_surface` value names the app:

```
Claude for Microsoft 365:
  office_agents/excel
  office_agents/powerpoint
  office_agents/word
  office_agents/outlook
Google add-ins:
  office_agents/google_docs
  office_agents/google_sheets
  office_agents/google_slides
```

Your sessions would be `office_agents/google_slides`. Coverage is stable for Claude for Microsoft 365 and in beta for the Google add-ins. The endpoints serve Claude Enterprise organizations only, and with HIPAA readiness enabled, these add-in sessions are not returned.